"Beta" and "research preview" are the two labels that Anthropic puts on some Claude features it offers before they become generally available. Either label tells you that the feature is still evolving. The two are not interchangeable, however, because each one describes a different stage of development: research preview marks the earlier stage, and beta marks a feature that is further along.